**Java SDK: which class declares Claude's text editor tool, and what's the tool's name string?**

*I guessed `"name": "text_editor"`, by analogy with `"bash"`.*

The name is `str_replace_based_edit_tool`. In the Claude API the text editor tool is declared like this:

```json
{"type": "text_editor_20250728", "name": "str_replace_based_edit_tool"}
```

Java exposes a typed builder for it, `ToolTextEditor20250728`, in `com.anthropic.models.messages`, and the other statically typed SDKs follow the same naming pattern. One optional field is available: `max_characters`, which caps the output of the tool's `view` command, the one that returns file contents or a directory listing. Don't supply an `input_schema`, because this Anthropic-defined tool has its schema built into the model. Your application performs the file operations, and it should confine every model-supplied `path` to a fixed project root.